Why would a key that just uploaded a plugin be unable to fetch that same plugin a moment later? In the Claude Enterprise Plugins API, permission to write does not imply permission to read. A key with only the write scope can send any `POST` or `DELETE` request and can validate a marketplace, yet it has no access to lookups or listings. The remedy is to put two scopes on one Enterprise Admin API key, which is allowed: `write:plugins` for the upload and `read:plugins` for the fetch that follows.